A user who has AWS CloudFormation stacks or templates and wants Pulumi programs in their place needs a conversion, a migration or an import. The Pulumi plugin in the Claude plugin marketplace has a skill for those operations, meant for requests such as leaving CloudFormation for Pulumi or converting a CFN (CloudFormation) template. That skill is named `cloudformation-to-pulumi`.